**Porting note: carrying the Claude Managed Agents reconnect from TypeScript to another SDK language**

When you translate a Managed Agents client out of TypeScript, names and syntax change, but the reconnect routine keeps the same shape. The routine exists because session events arrive over SSE (server-sent events), and SSE has no replay. A client that loses its connection and merely opens a new stream starts from "now" and silently misses whatever was emitted during the gap. Filling that gap is the client's job: it reads the history, then the live stream, and uses event IDs so that an event present in both is handled once.

The TypeScript calls to find equivalents for are both in the beta namespace, under `client.beta.sessions.events`:

```ts
// awaited: opens the live stream
const stream = await client.beta.sessions.events.stream(session.id)

// iterated: the full event history
for await (const event of client.beta.sessions.events.list(session.id)) { /* ... */ }
```

Two properties must survive the port.

1. **Order of operations.** Open the stream first, read `list` second, and consume the stream third. An open stream buffers on the server, so it can sit unread for as long as the history loop runs.
2. **One set of IDs for both loops.** TypeScript declares `const seenEventIds = new Set<string>()` above both loops. The history loop adds the ID of every processed event and calls `handle(event)`, the application's own handler. The live loop calls `handle(event)` only when `!seenEventIds.has(event.id)`, and adds the ID at that point. Use your language's set type, scoped so that both loops share the same instance.

The ID test guards the handler call and nothing else. The checks that end the live loop stay outside it in every language.